String shorthand is the briefest roster entry in Claude Managed Agents (beta): a bare agent ID such as `"agent_abc123"`, placed directly in `subagents.predefined_agents` of a `multiagent_20261001` block. It references the latest version of that stored agent, making it available to the coordinator, the agent that delegates work in the session. A string has no place for a version number, so a specific version needs the object form `{type: "agent", id, version?}`. In Python:

```python
"subagents": {"type": "enabled", "predefined_agents": ["agent_abc123"]}
```